# How Claude Code checks PowerShell deletions

A permission mode in Claude Code sets which actions Claude can take without asking you first. Deletions receive extra scrutiny on top of the mode. Bash `rm` commands are checked against a list of critical paths. When you enable the PowerShell tool, `Remove-Item` and the `cmd` built-ins `rd`, `rmdir`, `del`, and `erase` get their own checks, which are separate from that `rm` list.

For `Remove-Item`, the target determines the outcome. Claude Code considers three cases in order and applies the first one that matches.

1. **System paths.** These are the filesystem root and its top-level directories, drive roots and their top-level directories, and your home directory. The command is denied without a prompt in every mode, `bypassPermissions` included.
2. **Wildcards.** A bare `*` matches, as does any target that ends in `/*` or `\*`, including a glob under a shell variable such as `$dir/*`. The command is denied without a prompt in every mode. The denial comes before the classifier, the model that reviews actions in `auto` mode, sees the command.
3. **Your working directory or one of its parents, with `-Recurse`.** The command is handled like any other that needs approval. Modes that ask will ask you, `auto` mode sends it to the classifier, and `dontAsk` mode denies it. In `bypassPermissions` mode this check is skipped.

The first two cases give the same result whichever mode the session is in. Only the third varies with the permission mode.